**A `str_replace` input that adds one character**

`str_replace`, a command of Claude's text editor tool (`str_replace_based_edit_tool`, Claude Messages API), can express a fix as small as a single colon. In this input, `new_str` repeats `old_str` and appends `:` to complete a Python `for` statement in `primes.py`:

```json
{
  "command": "str_replace",
  "path": "primes.py",
  "old_str": "for num in range(2, limit + 1)",
  "new_str": "for num in range(2, limit + 1):"
}
```

The spacing inside `old_str` must match the file exactly. The developer's application performs the replacement and reports the result to Claude.